Each new term, a school's head of science rebuilds the department's planning space in ClickUp: a folder for the term, with a list inside it for every course. He would like to know whether Claude's ClickUp link deals with this structure or only with the tasks inside it.

Lists and folders both have their own tools in the ClickUp connector for Claude. Four tools concern lists: `clickup_create_list`, `clickup_create_list_in_folder`, `clickup_get_list` and `clickup_update_list`. Three concern folders: `clickup_create_folder`, `clickup_get_folder` and `clickup_update_folder`. His termly setup matches `clickup_create_folder` for the term's folder and `clickup_create_list_in_folder` for each course list placed within it. For checking or changing what already exists, the connector has a get tool and an update tool for lists, and the same pair for folders.